**New to this. How exactly should I package and upload my marketplace for validation?**

Validate Plugin Marketplace Archive (`POST /v1/organizations/plugin_marketplaces/validate_archive`, Plugins API, Claude Enterprise organizations only) takes a form-data body with one file part named `archive`, sent with a filename. The file is a `.zip` of the marketplace directory, DEFLATE- or STORE-compressed, at most 32 MB. Its contents can sit at the root or be wrapped in one folder, as a Git host's download produces.

A part without a filename, a second archive part, or any other form field returns a 400. A larger archive returns a 413.

```bash
curl https://api.anthropic.com/v1/organizations/plugin_marketplaces/validate_archive \
    -H 'Content-Type: multipart/form-data' \
    -H 'anthropic-version: 2026-10-21' \
    -H "Authorization: Bearer $ANTHROPIC_API_KEY" \
    -F 'archive=@/path/to/archive'
```